Support agents succeed or fail on how well they judge when to escalate, which is why the customer-support breakout in Anthropic's agent-sdk-workshop repository singles out the system prompt as the interesting part to tune. A prompt might say "only escalate if the KB has no answer", tying the decision to the knowledge base. It might instead say "Escalate anything involving Enterprise customers", tying it to the customer's plan tier. Choosing between wordings like these is how participants vary the escalation threshold.